**Wrong tool, or no call at all?**

Start by asking which of two symptoms a Claude API integration has. If a file-search request keeps going to a similar tool, rewrite the descriptions so that each says when the tool should be used in addition to what it does; ambiguous descriptions are the likely cause. If one tool is never invoked, scan the tool list for a repeated name and supply `input_examples` that make its purpose concrete. That second symptom likely traces to a tool name collision or an overly generic schema.